The `org:admin` scope is what an OAuth access token must carry before the Claude API's Federation endpoints, which manage federation issuers and federation rules, will accept it. Such a token comes from one of two places. One is a login command that names the scope:

```
ant auth login --scope org:admin
```

The other is a workload identity federation (WIF) rule. An Admin API key cannot stand in for this token.